**Taking back a standing approval on a recurring task**

Owen manages a restaurant and has a Claude scheduled task that uses the Google Calendar connector to add prep blocks to his week. The first time Claude asked to add an event, he selected **Allow for all scheduled runs**. Now new blocks appear without a request, and he wants to review them again.

That selection lets later runs of the task use the tool without asking. To undo it, Owen opens the scheduled task, sets it to **Manual**, and removes any approval listed under **Always allowed**.

Each scheduled task has its own approval mode. For any other task that uses Google Calendar, Owen selects **Manual** on that task if he wants to approve its changes himself.